**Q: We use both prompt cache durations with Claude. Do the OpenTelemetry spans break down cache writes by duration?**

They do, but only on spans for Messages API requests. Two integer attributes give the split:

- `anthropic.usage.cache_creation.ephemeral_5m_input_tokens` counts tokens written to the 5-minute cache.
- `anthropic.usage.cache_creation.ephemeral_1h_input_tokens` counts tokens written to the 1-hour cache.

Streaming brings one caveat. On the Anthropic SDK's span for a streaming response, both attributes count only the tokens written before the first output token, so later cache writes aren't in those two numbers. For cache writes without the duration breakdown, the attribute is `gen_ai.usage.cache_write.input_tokens`.